Creating an invoice and emailing it arrive as two requests in the same Claude reply in a freelancer's bookkeeping app. The email makes no sense if the invoice was never created, and the developer wonders whether the Messages API obliges the app to run both at once.

It does not. With parallel tool use, one assistant turn can hold several `tool_use` blocks, but for custom tools like these the execution order is the developer's choice. When calls have ordering dependencies, running the batch sequentially and stopping on the first failure is a valid strategy. The condition is that every call left unrun still gets a `tool_result` with `is_error: true` and a brief explanation:

```json
{
  "type": "tool_result",
  "tool_use_id": "toolu_02",
  "is_error": true,
  "content": "Not executed: the preceding create_invoice call failed."
}
```

This block goes in the same user message as the failed call's result.